**Is re-approval idempotent? I'm writing the handler for the code exchange and want to know whether an already-linked profile needs its own branch.**

Give it a branch, because there's no single result. In Linked billing (Claude Platform, beta), a connection ties a customer's Claude organization to one of your user profiles. Sending the customer to approve for a profile that already has a connection counts as approving again.

The code exchange then depends on two things: the scopes on the existing connection and the scopes just approved.

- `billing:attribution` repeated: you get the same connection ID and a new access token.
- `billing:attribution offline_access` repeated: you get `invalid_grant`, and the connection is untouched.
- Different scopes: the old connection and its OAuth tokens end, and a new connection with a new ID replaces it.